Gift ideas are piling up for Malik, a night-shift nurse shopping for his father, and most of them cost too much. He wants only items below fifty dollars, and a sale price would be welcome.

In the Gadget Flow plugin for Claude, the skill that handles this is `filter-gadgets`. It narrows Gadget Flow products by budget, price range, category, brand, collection, use case, must-have features, availability or current discount. Budget covers his spending limit, and current discount covers his interest in sale items.

According to the listing in the Claude marketplace, the skill is meant for cases such as a shopper adding a budget or saying "under" a price. Once the plugin is added, Malik can ask for Gadget Flow gifts "under $50" that are currently discounted.